In a planning document for a warehouse inventory Q&A tool on the Claude API, two speed-up ideas carry the tag "adds no cost". The product manager reads this as permission to ship both without testing.

That reading stretches the label too far. In the claude-api skill's `/claude-api latency-optimize` workflow, "adds no cost" is a statement about dollars: the change does not raise the bill. It makes no promise about the answers that warehouse staff will receive. No latency change may be described as free, safe or unable to change answers until the project's eval, its test of answer quality, says so. Both tagged ideas should go through the inventory tool's eval like any other change, and each also needs a measurement showing that the wait fell on this workload.